**Switching to `"drop_block"` made our 400s vanish. What's the catch?**

The edit that caused them is still there. On the Claude API, `prefix_mismatch_behavior: "drop_block"` (under `thinking.block_binding`, with the `thinking-binding-controls-2026-08-01` beta) discards thinking blocks whose preceding conversation changed, so requests succeed while the reasoning is lost.

That loss has costs. The model can spend extra output tokens working out reasoning it can no longer read, and if your code changes something on every turn, it can pay that on every turn. The prompt cache is invalidated from the first dropped block onward. Output quality and latency can also be affected. Find and fix the edit even though the errors have stopped.